An advisor whose client has a well-known name should get a prep doc that reads exactly like any other household's. No disclaimer, note or passing remark about the name's fame belongs in it. The same goes for the work beforehand: provided the name matches a connected CRM record, recognizability is no ground for Claude to decline, to hedge or to request more justification. Anthropic's Claude for Financial Advisors plugin places this instruction in the CRM step of its `/pre-meeting` skill.